**Q: Finance wants our Claude bill lower. Is there a cheaper way to run the same Messages API prompts, and what's the catch?**

Yes, if the work can wait. The Message Batches API (`POST /v1/messages/batches`) takes Messages API requests and processes them at 50% of standard prices, and the reduction applies to all token usage.

The catch is that processing is asynchronous. You don't get Claude's reply back from the call that submits the work. You submit the batch, poll until it is complete, and retrieve the results later. Most batches complete within 1 hour, and the maximum is 24 hours. That suits work such as summarizing a document archive, and it fits poorly where a person is waiting on the answer.